**Why does my cache warm-up call return `invalid_request_error`?**

*I copied my production Messages API request, streaming and all, and only changed `max_tokens` to 0 to prime Claude's prompt cache. Rejected. What's incompatible?*

Streaming is one cause. A `max_tokens: 0` pre-warm request writes the cache without generating anything, so the Claude API refuses settings that imply output. Any one of these triggers `invalid_request_error`:

- `stream: true`
- extended thinking, meaning `thinking.type: "enabled"`
- structured outputs, meaning `output_config.format`
- a `tool_choice` of `{"type": "tool", ...}` or `{"type": "any"}`

Each asks for something that a budget of zero tokens cannot deliver. Send your warm-up call without `stream: true`, then check it for the other three settings.